**`user.message` as a test of async tools**

`user.message` sent while a tool call is open tests whether async tools, which let the agent respond during calls, work in a Claude Managed Agents (beta) session. During a `deploy` custom tool call, the later events can look like this, where `E1` is the ID of the call's event and intermediate status events are omitted:

```text
user.message               "While that runs, draft the release note."
agent.message              the draft
user.custom_tool_result    E1
agent.message              the outcome of the deploy
session.status_idle        end_turn
```

Other orders are equally correct, so a client must not require the response to precede the result.